A developer building a trip-planning chatbot on the Messages API hits a common moment: twenty turns in, the traveler switches to a business account, and the assistant needs new standing instructions about which bookings to suggest. Rewriting the instructions at the top of the request would throw away the cached conversation.

Mid-conversation system messages fit this case. On a supported model such as claude-opus-5-6, the developer appends a message whose `role` is `"system"` to `messages`, at the position where the new instruction should begin to apply. Everything earlier in the prompt is untouched, so the cached prefix (the opening part of the prompt that prompt caching reuses) remains valid.

```json
{
  "role": "system",
  "content": [
    {"type": "text", "text": "Suggest only business-class options from now on."}
  ]
}
```

The message has to satisfy the placement rules for mid-conversation system messages.